`param.Null[int64]()` is the value that makes the Go SDK's work poller non-blocking when assigned to `BlockMs`. A webhook-woken Claude Managed Agents self-hosted worker sets it along with five other fields:

```go
environments.NewWorkPoller(ctx, client, environments.WorkPollerOptions{
    EnvironmentID:      environmentID,
    EnvironmentKey:     environmentKey,
    BlockMs:            param.Null[int64](),
    ReclaimOlderThanMs: param.NewOpt[int64](2000),
    Drain:              true,
    AutoStop:           param.NewOpt(false),
})
```

`Drain: true` stops the poller once the queue is empty, `ReclaimOlderThanMs` re-claims items leased to a dead worker, and `AutoStop` is false because `HandleItem` force-stops each item.